Dmitri builds a live coding assistant in Python on Claude Opus 4.6. He upgraded the Anthropic Python SDK on the day the model arrived in it, and has not touched the dependency since. A colleague mentions a speed-oriented option for the same model, but Dmitri cannot find it in his installed library.

The option is fast mode, and it came one release after the model. The Anthropic Python SDK added Claude Opus 4.6 and adaptive thinking in version 0.78.0, released on 2026-02-05. Version 0.79.0, released two days later on 2026-02-07, enabled fast mode for `claude-opus-4-6`. Dmitri's 0.78.0 install therefore has the model and adaptive thinking but not fast mode, and moving to at least 0.79.0 gives him all three.